**`add_message(message)` with compaction in the Claude API Rust SDK**

`add_message()` appends a turn to a request's conversation in the Claude API Rust SDK. When compaction (a beta feature, header `compact-2026-01-12`) is on, pass it the whole response object. Doing so keeps the compaction blocks in the response's content. `message.text()` returns only text, so a turn built from it loses those blocks. Declare the params with `let mut` so they can be reassigned.

```rust
let message = client.beta().messages().create(&params).await?;
params = params.add_message(message); // keeps compaction blocks
```